A chain in Claude for Manufacturing stops at each gate and says which gate and which step it stopped at, using the chain's own numbering, according to `approval-gates.md`. An example message reads: "Paused at Gate 1, step 4. The questions are drafted for you to send. Nothing downstream runs until the customer answers." Asked where sign-off is needed, the chain lists every gate with its step rather than giving a bare count. Work beyond a gate is not drafted early: no customer quote while its questions are open, and no hours from a model the estimator has not confirmed.